macOS 14 is the minimum operating system for letting Claude click, type and see the screen from the Claude Code CLI. On anything older, or on a platform other than macOS, running `/mcp` won't show the server that provides this screen control. The server in question is built into Claude Code and is named `computer-use`, so checking the macOS version is an early step when that name is missing.